Ines runs IT for a clinic network whose Claude Enterprise organization has HIPAA enabled and Anthropic's Business Associate Agreement (BAA) accepted. She sees staff using Claude Code and Cowork every day and assumes that anything they can open falls under the agreement.

That assumption is wrong in her case, because the Primary Owner has not applied the HIPAA configuration, the separate setup for Claude Code (local mode) and Cowork (local mode). Members can still use both products where an Owner has them turned on, but coverage is narrow. Claude Code in the terminal and in the Code tab of Claude Desktop is covered only through zero data retention (ZDR) for Claude Code, which is available for qualified accounts only. Claude Code without ZDR is not covered, and neither is Cowork. To bring both local products under the BAA, the Primary Owner applies the HIPAA configuration to them.